**We have Docker and an old cosign 2 install. Is that enough to build tunnel images that work with our TLS-intercepting proxy?**

Not yet. Building Claude Enterprise MCP tunnel images for a forward proxy that intercepts TLS calls for cosign 3 or later, so upgrade cosign first. Alongside Docker and cosign, gather three more things:

- a container registry
- your choice of certificate option for the tunnel
- the forward proxy's root certificate authority (CA) certificate, in the copy that your network team holds

This list applies only when you build images for TLS interception.